A statistician at an institute on the Claude Enterprise plan wants her analysis done in R, but it will not run in the cloud and package installs fail. At another organization, an administrator wants the reverse: no packages installed at all.

Both cases are settled by an Owner in **Organization settings > Capabilities**, on Team and Enterprise plans.

To let Claude Science use R or install packages in the cloud, the Owner turns on **Allow network egress**. If **Domain allowlist** is **None**, the Owner also changes it to **Package managers only**. The statistician needs to ask her Owner for those changes.

To block package installs in the cloud, the Owner sets **Domain allowlist** to **None** and leaves package sites out of **Additional allowed domains**. The second administrator should check both places.